**Q: My app sends a lot of Zoom API calls. Is there a simple way to cap how many are in flight at once?**

A request queue does this. For high-volume applications, the rate-limits reference in the Zoom plugin (from Anthropic's knowledge-work-plugins repository) gives a JavaScript class, `RateLimitedQueue`. Its constructor defaults to `maxConcurrent = 10` and `minDelayMs = 100`. Each request goes in through `queue.add(() => fetch(...))`, no more than `maxConcurrent` run together, and after one finishes the queue waits `minDelayMs` before taking the next.

```javascript
class RateLimitedQueue {
  constructor(maxConcurrent = 10, minDelayMs = 100) {
    this.queue = [];
    this.running = 0;
    this.maxConcurrent = maxConcurrent;
    this.minDelayMs = minDelayMs;
  }
  
  async add(requestFn) {
    return new Promise((resolve, reject) => {
      this.queue.push({ requestFn, resolve, reject });
      this.process();
    });
  }
  
  async process() {
    if (this.running >= this.maxConcurrent || this.queue.length === 0) {
      return;
    }
    
    const { requestFn, resolve, reject } = this.queue.shift();
    this.running++;
    
    try {
      const result = await requestFn();
      resolve(result);
    } catch (error) {
      reject(error);
    } finally {
      this.running--;
      await sleep(this.minDelayMs);
      this.process();
    }
  }
}

const queue = new RateLimitedQueue(10, 100);
const results = await Promise.all([
  queue.add(() => fetch('/api/users/1')),
  queue.add(() => fetch('/api/users/2')),
]);
```